`prompts/04-translation-kickoff.md` is the prompt that the `code-migration` skill of the Claude Code Migration Kit has Claude run after the stress test is signed off. Its queue is `scripts/queue_runner.mjs`. There is a precondition: Claude confirms that `migration/manifest.tsv` exists before running the prompt. That manifest comes from an earlier phase, since the closing action of prompt 01 generates it.